**Our MCP tunnel's CA is already revoked. Is recovery a separate process? (Claude Enterprise)**

*One of our Owners revoked the tunnel's certificate authority. Do I need some special recovery runbook, or does the usual replacement work?*

The usual one works. Pick the certificate authority (CA) replacement procedure matching what you supplied at deployment (no certificate, a CA and its key, or a server certificate), and adjust it in three ways:

1. If a connect token leaked, deploy the new token before anything else, following the guidance for responding to a leaked token.
2. Leave out the revocation of the old CA.
3. Keep the setup token cleanup. When the procedure uses a setup token, an Owner still revokes it, and on Helm you still delete the `tunnel-setup` Secret.